A platform engineer hits a chicken-and-egg problem: her deploy needs a webhook signing secret, yet the secret is issued only after she registers a URL that the deploy prints.

The Cloudflare Containers demo in anthropics/claude-quickstarts solves this with a placeholder. From `cloudflare-containers/`, after putting the `env_...` ID into `wrangler.toml` as `ANTHROPIC_ENVIRONMENT_ID`:

```sh
npm install
npx wrangler secret put ANTHROPIC_ENVIRONMENT_KEY
npx wrangler secret put ANTHROPIC_WEBHOOK_SECRET    # any placeholder for now
npx wrangler deploy
```

The deploy prints the Worker's URL. She registers it in the Console (Manage -> Webhooks) for the event `session.status_run_started`, in the same workspace as the environment. The Console issues a `whsec_...` secret, which she sets for real by running `npx wrangler secret put ANTHROPIC_WEBHOOK_SECRET` again.